From 3.3 to the mid-4s: that is how far agent evaluation scores climbed at SK Telecom (SKT), as reported in Anthropic's case study. Reaching the mid-4s satisfied the standards that SKT sets for service deployment. The scores concern the solutions SKT built on Claude in Amazon Bedrock to support its customer service agents.